The onboarding script at a meeting-summary company creates a record for each new business client and switches that client live on the next line. An engineer wonders whether creation alone means that the client is approved.

It doesn't. Under Enterprise Frontier Safeguards (EFS), a beta feature on Claude Models on Google Cloud (Google managed), each end customer has a user profile whose ID starts with `uprof_`. Before sending that customer's requests, retrieve the profile and read its status. With the Python SDK:

```python
client = anthropic.Anthropic()

profile = client.user_profiles.retrieve(profile_id)

print(profile.programs)
```

Here `profile_id` holds the stored `uprof_` ID. The field to check is `programs.efs.status`, written `Programs.Efs.Status` in C# and Go.

* `active`: the script may start sending requests.
* `pending`: check again later.
* `rejected`: this end customer can't use EFS.

The script should hold the client back until the status is `active`.